Marta leads a small agency where the mobile developer works in Android Studio, the backend pair uses GoLand, and she maintains an older PHP site in PhpStorm. She wants everyone to use the same AI coding assistant without changing editors.

Claude Code, Anthropic's coding assistant that runs as the `claude` command, connects to JetBrains IDEs through one dedicated plugin. Most JetBrains IDEs are supported, among them IntelliJ IDEA, PyCharm, Android Studio, WebStorm, PhpStorm and GoLand, so all three of her team's editors are covered. The plugin, labeled **Claude Code [Beta]** in the IDE's settings, adds interactive diff viewing, which shows code changes in the IDE's own diff viewer, and selection context sharing, which passes the current selection or tab to Claude Code. Each person installs the Claude Code CLI and then the plugin from the JetBrains Marketplace.